**Do I have to pick a model for each Claude Tag channel? If I do pick one, what can go in the field?**

Picking one is optional. When no settings level sets a model, Claude uses the product's default model. To choose one for a Slack channel, send the `model` setting, for example in the `settings` object of the beta Claude API request `POST /v1/organizations/claude_tag/slack_channels`. The value is a string of 1 to 128 characters, and it can be either the identifier of a model or the name of a model line. In both cases your organization must be entitled to it for Claude Tag. Null clears the setting.